**Embedding a Zoom meeting in React with join and error state**

Embedding a Zoom meeting in React with visible progress and errors takes two `useState` values (`isJoining`, `error`) and two refs. One ref is a `useRef<HTMLDivElement>` container; the other, `clientRef`, is filled once in `useEffect` from `ZoomMtgEmbedded`, imported from `@zoom/meetingsdk/embedded`. The join handler asks a backend for `signature` and `sdkKey` with role 0, initializes, then joins. The partner-built Zoom plugin's zoom-meeting-sdk-web skill calls this its production-ready React pattern, built on the Meeting SDK's embeddable Component View.

```tsx
const joinMeeting = useCallback(async () => {
  if (!clientRef.current || !containerRef.current) return;

  setIsJoining(true);
  setError(null);

  try {
    const response = await fetch('/api/signature', {
      method: 'POST',
      headers: { 'Content-Type': 'application/json' },
      body: JSON.stringify({ meetingNumber, role: 0 }),
    });
    const { signature, sdkKey } = await response.json();

    await clientRef.current.init({
      zoomAppRoot: containerRef.current,
      language: 'en-US',
      patchJsMedia: true,
      leaveOnPageUnload: true,
    });

    await clientRef.current.join({
      signature,
      sdkKey,
      meetingNumber,
      password,
      userName,
    });
  } catch (err) {
    setError(err instanceof Error ? err.message : 'Failed to join');
  } finally {
    setIsJoining(false);
  }
}, [meetingNumber, password, userName]);
```